During a design review, Hana argues that a dedicated number is clearer for "no such resource" and proposes keeping `-32002` in her team's Model Context Protocol (MCP) server. A teammate asks why the protocol's own proposal moved away from it.

MCP proposal SEP-2164, created on 2026-01-28, rejected `-32002`, which several SDKs called RESOURCE_NOT_FOUND, because of where the number sits. It lies between `-32000` and `-32099`, the JSON-RPC "server error" range. JSON-RPC reserves that range for implementation-defined server errors, meaning errors that an individual implementation defines for itself. It is not intended for protocol-level semantics, and a missing resource is a condition that MCP treats at the protocol level.

For that reason the proposal has servers return `-32602` (Invalid Params) for a resource that does not exist. Hana's server should do the same, subject to the current MCP specification.